**What stops Claude from deploying to production during an unprompted session**

A long Claude Code task without permission prompts can still reach live systems. Claude might try to ramp, toggle, or delete a production feature flag, edit DNS records or TLS certificates, or write to a secret manager. It might hand out IAM or repository permissions, change shared infrastructure, mass-delete objects in cloud storage, or run a production deploy or migration. Each of these is blocked by default by the classifier, the model that reviews actions on your behalf when the session's permission mode is auto mode.